An urgent care manager keeps finding missed charges. A busy visit had an exam, an X-ray, a vaccine and two lab results, yet only the exam reached the bill. She wants a fixed way to go through a note so that nothing performed is skipped.

Step 1 of the procedure-coding skill, part of Anthropic's anthropics/healthcare repository, supplies one. It tells Claude to read the documentation and list each distinct billable service performed at that encounter, going category by category. The six categories are evaluation and management (the visit itself), ancillary services that ride alongside the visit, procedures and surgery, laboratory and pathology, imaging, and medicine services.

Applied to her example, the exam falls under evaluation and management, the X-ray under imaging and the vaccine under medicine services, and each lab test with a result in the note is listed as well. Code lookup comes afterward, in Step 2.